Anthropic's app review for Linked billing, in the Claude Platform OAuth beta, normally follows publishing an app and follows changes to a live app's name, logo, homepage, or redirect URIs. It doesn't apply to an organization with invoiced billing, meaning one that Anthropic invoices for its API usage. Such an organization's app skips the review when it's published, and none of the changes made to the live app start one.